**Incident review: a 403 on one host out of five**

*Context.* A Python batch job calls Claude through Claude Platform on AWS with `AnthropicAWS()`. It is meant to sign its requests with the role attached to each instance. After a release, four hosts worked and the fifth got a 403 on every call.

*First finding.* The team suspected the network, but the status code ruled that out. On Claude Platform on AWS a 403 shows that the request arrived at the server. The failing host was calling the expected address, which follows the pattern `https://aws-external-anthropic.{region}.api.aws/v1/...`, with SigV4 signatures for the service `aws-external-anthropic`. That left the two things to check for a 403: an incorrect `workspace_id`, or a calling principal (the IAM identity that signed the request) lacking an IAM action.

*Second finding.* `ANTHROPIC_AWS_WORKSPACE_ID`, the value that routes calls to the team's Claude workspace, was identical on all five hosts, so the workspace ID was not at fault.

*Cause.* The fifth host still exported `AWS_ACCESS_KEY_ID` and `AWS_SECRET_ACCESS_KEY` from an old experiment. The client's credential lookup follows the standard AWS order:

1. explicit constructor arguments
2. environment variables (`AWS_ACCESS_KEY_ID`, `AWS_SECRET_ACCESS_KEY`, `AWS_SESSION_TOKEN`)
3. the shared profile
4. an assumed role or instance metadata

The leftover keys matched at step 2, ahead of the instance role at step 4, and their principal did not have the needed IAM action.

*Fix.* The team removed the two variables. The host had no shared profile, so the client picked up the instance role and the 403s stopped.